Leo manages a print shop and has taped a list of command names beside his monitor, worried he'll need the exact one each time he asks Claude for help.

He can take the list down. In the Claude Small Business plugin (Pro, Max, Ultra, Team or Enterprise plan), each skill is a set of instructions for a specific task, and Claude picks the one that fits from a plain description. Leo types the job the way he would hand it to a person, with no skill name:

```
Which invoices are overdue, and which ones should I follow up on first?
```

If what comes back isn't the job he meant, he types `/` in the chat bar and chooses the skill from the list himself. Either way, Claude follows that skill's instructions for the task.